Classroom handouts that go through black-and-white printing and frequent photocopying cannot rely on color to carry meaning. For that reason Claude, when making Design canvas pages for a tiered lesson, is told to treat color as allowed but never essential, to leave a print margin, and to give every page a plain white background, #ffffff. These instructions come from `claude-artifact.md`, the rendering file of the `k12-lesson-differentiation` skill in the anthropics/k12-teacher-skills repository on GitHub.